**Who draws the expand and close buttons?**

A freelancer finishing a floor-plan viewer for an estate agency has a checklist question: which buttons for enlarging and leaving the view are his job, and which come from Claude?

The viewer is an MCP App, an interactive interface that appears within Claude's conversation. For full screen mode, the app provides its own fullscreen button, so he has to build that one. The close button isn't his to draw, because it appears in the native header bar.

He may also see a second way in. Where the side panel is available, Claude on web and desktop shows its own expand button above an inline app that supports `fullscreen`. The side panel holds an app beside the conversation, and it isn't available in every organization or conversation, so his own button still matters.